Moving an application from a Claude Console account to a cloud provider's Claude offering changes where its credential comes from. On a cloud platform, the platform's own credentials authenticate the code. This applies to Amazon Bedrock, in both its `bedrock-runtime` and `bedrock-mantle` forms, and equally to Claude in Microsoft Foundry, Claude Models on Google Cloud and Claude Platform on AWS.